**Q: Are tool updates in Claude Managed Agents merged like a patch, and do running sessions pick them up?**

No on both counts. In Claude Managed Agents (beta), an agent update replaces the whole `tools` array (`Tools` in the C# and Go SDKs). If the agent has the built-in toolset plus a custom tool and you send only the toolset, the custom tool is gone. Send every entry you want to keep.

An agent update also reaches only new sessions. A session that already exists is tightened separately, by updating that session's tools. The session must be `idle` for this, and the session update follows the same rule: it replaces the entire `tools` array.